The advisor tool, which is in beta on Claude Platform, pairs an executor model with a second model that advises it. With Claude Fable 5.2 as the executor, only two advisors are accepted: Claude Fable 5.2 and Claude Mythos 5.2. Any other choice returns a 400 error. A Claude Opus 5.5 executor is less restrictive and takes several advisors, including Claude Opus 5.5 and Claude Fable 5.1. When you move the executor to Claude Fable 5.2, change the advisor's `model` to `claude-fable-5-2` or `claude-mythos-5-2` in the same update.